Most organizations loosen their Claude governance posture once pilot evidence is in hand. At the same stage, admins admit another wave of departments, take a further tier of connectors through security, keep an eye on spend patterns and adjust controls, and offer self-service resources. Support becomes tiered, going from champion to program team to Anthropic. Meanwhile each champion holds a skills workshop, surfaces skills that teammates built, moves the strongest into the department's plugin, and posts wins for other departments. The skill flywheel begins in this stage, which is Phase 2 of the rollout, called Expansion.